# When some users can't leave Claude Enterprise

Executives who work from a phone or tablet have no mobile app in Claude Desktop on a third-party provider (Claude Desktop on 3P). Work done under an access program may also be unable to move if the cloud provider doesn't yet support the program. In cases like these, closing the old organization is the wrong step. Admins hold on to the affected seats and continue with a smaller Claude Enterprise organization.